Spending on the Claude API can fall sharply while answer quality holds and responses speed up. Anthropic measured a saving of 83% to 86% on a small triage agent, and a research agent became cheaper by a factor of 4.8 to 7.2. The feature behind both results is prompt caching, the lever to turn on before trying any other.